Claude Enterprise pricing stays usage-based under the unified Claude experience, which combines chat and Cowork. In October 2026, Anthropic said its newest models were more efficient than their predecessors. Billed through usage, Claude Opus 5.5 costs 40% less to run than Claude Opus 5 on typical workloads, and Claude Sonnet 5.5 costs up to 30% less than Claude Sonnet 5 for most work, according to the company.